`ListWorkspaces`, like `CreateWorkspace`, works at the scope of the account on Claude Platform on AWS. An IAM statement that names a workspace ARN as the resource for either action has no effect, so both are granted with `Resource: "*"`. A service account whose other permissions are limited to one workspace gets enumeration through a separate statement:

```json
{
  "Effect": "Allow",
  "Action": "aws-external-anthropic:ListWorkspaces",
  "Resource": "*"
}
```

Granting `aws-external-anthropic:CreateWorkspace` follows the same form.